A head of analytics at a retail chain is about to review the documentation Claude generated about his company's warehouse. Before opening the files, he wants to know what categories of content have a defined format he can check against.

The data-context-extractor skill, from the data plugin in Anthropic's anthropics/knowledge-work-plugins repository, generates company-specific data analysis skills and sets Reference File Standards for them. The standards cover three kinds of documentation: table documentation, metrics documentation and entity documentation. Each kind has its own list of fields. Table documentation includes items such as Location and Primary Key. Metrics documentation includes items such as Formula and Caveats. Entity documentation includes items such as Primary Table and ID Field(s). In the generated skill's structure, these topics correspond to the `references/tables/` folder, `references/metrics.md` and `references/entities.md`.